Every Monday, the seller operations lead at an online marketplace fields the same questions from merchants: how did my shop do, what is in stock, should I run a sale? He would like an internal assistant that handles this work so that merchants can ask for themselves.

Merchant agents in Anthropic's blueprint for commerce agents on Claude fit this need. They are internal agents that run store operations so merchants can question performance, as opposed to the blueprint's consumer agents, which talk with shoppers. The merchant agent has five listed skills: sales analytics and insights, catalog and inventory management, promotions, campaign management, and personalization and memory. His three Monday questions line up with the first three skills. His team would fork the blueprint's repository, choose the merchant agent type, and pick the skills it needs.